**Unrecognized event names and Google Cloud v1 endpoints in Java**

Java code that reads a stream of server-sent events from the Claude API can receive an event whose name the SDK does not recognize, because the client started yielding such events on 2026-10-20. On that date the SDK's Google Cloud module also moved to the v1 endpoints and added the organization endpoint. Version 2.74.0 of the Anthropic Java SDK made both changes.